**When our agent fails an eval case, we fix that newest failure right away. That's the right priority, yes?**

Anthropic's forward deployed engineers typically work the other way: they fix the most common failure mode first, not the most recent case. During hillclimbing, the loop of refining an agent against its evals, teams use Claude Code to parse large numbers of agent trajectories and feedback from subject matter experts. That analysis helps identify root causes and groups failures into clusters, such as stopping before verifying the output or choosing the wrong tool.

Their reasoning is that clustering before patching keeps the agent tuned to the end-to-end workflow instead of to individual cases.